**Comparing the Three Commands of the Productivity Plugin**

The Productivity plugin in the Claude marketplace gives Claude a persistent understanding of a user's work through task management, workplace memory, and a visual dashboard. Its listing names three commands, one for setup and two for review.

| Command | Kind of operation | What it does |
|---|---|---|
| `/start` | Initialization | Initializes tasks, memory, and the visual dashboard |
| `/update` | Quick triage | Triages stale items and checks for memory gaps |
| `/update --comprehensive` | Deep scan | Scans email, calendar, and chat to surface missed todos and suggest new memories |

The setup command lines up with the plugin's design. The three things that `/start` initializes correspond to the plugin's three components: tasks for task management, memory for workplace memory, and the dashboard itself.

The two review commands differ in depth. Plain `/update` is the quick option, and the listing describes its work as triage of stale items along with memory gap checks. Adding the `--comprehensive` flag turns the command into a deep scan across three channels, namely email, calendar, and chat.

Both forms of `/update` have a task side and a memory side. On the task side, the quick form deals with stale items, while the comprehensive form brings missed todos to the surface. On the memory side, the quick form checks for gaps, while the comprehensive form suggests new memories.